A headless server or a container with no audio capture device gives Claude Code voice dictation nothing to record from, even with the SoX recording tool installed. Move Claude Code to a machine with a microphone; the error for this case is `Voice mode needs a microphone, and SoX couldn't open one`. When SoX itself is what's missing on Linux, install it using the command printed in the error, such as:

```
sudo apt-get install sox
```

That missing-tool case is reported as `Voice mode needs SoX to record`.